**Anatomy of the Zoom plugin's production webhook server**

The Zoom plugin, kept in the partner-built folder of the anthropics/knowledge-work-plugins repository on GitHub, is a Claude plugin for planning, building and debugging Zoom integrations. Its rest-api skill contains an example file, `webhook-server.md`, with a complete production Express.js server that receives Zoom webhook events.

Configuration comes from the environment. The webhook secret is read from `process.env.ZOOM_WEBHOOK_SECRET`, and the port is `process.env.PORT || 3000`. Two pieces of middleware run before the routes: `express.json()` parses request bodies, and a logger prints the timestamp, method and path of every request.

The `POST /webhook` route works in a fixed order. It first checks whether `event === 'endpoint.url_validation'`, which marks a CRC (Challenge-Response Check) request from Zoom, and answers it. Every other request has its signature verified, and a failed check ends with 401 Unauthorized. The whole route sits in a `try` block whose `catch` returns 500 Internal Server Error.

A verified event is not processed before the reply. The server schedules the work and responds at once, so that Zoom receives its answer within 3 seconds:

```javascript
setImmediate(() => {
  handleEvent(event, payload).catch(error => {
    console.error('Error handling event:', error);
  });
});

res.status(200).send();
```

`handleEvent` is an async function built around a `switch`. It has cases for `meeting.started`, `meeting.ended` and `recording.completed`, and its default branch logs anything else as an unhandled event. Beyond the webhook route, the server offers `GET /health`, which returns `{ status: 'ok', timestamp }`, and on `SIGTERM` it logs a shutdown message and exits with code 0.